A website owner may want three answers about AI search. Can ChatGPT, Claude, Perplexity, Gemini and Google AI Overviews reach the pages and read them? Do they cite the site or name the brand? What should be improved for readers? An AEO (answer engine optimization) audit of one's own website addresses those questions, and Atlan offers one through its Claude marketplace plugin "AEO Skills: AI Visibility Audit and Reports".